Every Monday, Aisha opens new threads in her marketing team's Slack channel and asks Claude for Sonnet in each one. She'd like new threads to simply begin there.

Claude Tag supports a default model per channel. The request has to mention the channel, since asking about the thread alone changes only that thread:

```text
@Claude use Sonnet for this thread, and make it the default model for this channel.
```

Claude then sets the default, and new threads in the channel start on it. One setting can stop this: when an Owner or a Claude Tag admin has set **Channel member edits** to **Block** for the channel, Claude declines to change the channel default. In that case Aisha can still ask for the switch in the thread alone.